An agronomy startup's crop-advice agent needs a key that exists as a file on the host. The developer put the host path into `.env`, but the server can't find anything there.

The Docker Compose stack for self-hosted Claude Managed Agents needs a file credential mounted into the container. Put the file beside `docker-compose.yml`, and add a line like this one to the `x-server-mounts` list in `docker-compose.yml`:

```yaml
- ./gcp-key.json:/etc/cma-server/gcp-key.json:ro
```

The path after the first colon, `/etc/cma-server/gcp-key.json`, is where the file appears inside the container. Use it as the value of the setting that names the file, or as the variable's value in `.env`. A variable must also be named in the `environment:` list of the `cma-server` service. Then run `docker compose up -d`. Because an upgrade replaces `docker-compose.yml`, add the mount again before starting a new release's stack.